**Enterprise-Managed Authorization (MCP extension)**

Enterprise-Managed Authorization is an official authorization extension for the Model Context Protocol (MCP) that provides centralized access control via enterprise identity providers. With it, employees access MCP servers through their organization's identity provider (IdP). The extension is never active by default and depends on explicit support in the MCP client.